Amazon Bedrock gives fallback credit two beta header choices, `fallback-credit-2026-07-01` and `fallback-credit-2026-06-01`. Amazon Bedrock (bedrock-runtime) and Claude Models on Google Cloud (Google managed) have the same pair. Neither `server-side-fallback-2026-07-01` nor `server-side-fallback-2026-06-01` is listed for these three platforms. Fallback credit is the Messages API beta whose token, returned with a refusal, lowers the price of retrying on another model. On these platforms the token is bound to the caller identity, since there are no workspaces.